**Q: I'm a product manager, I don't write code, and our designer doesn't either. Is there anything in these AI coding agents for people like us?**

There is, according to Anthropic's guide on scaling agentic coding across an organization. The guide says agentic coding tools, AI systems that act as autonomous coding agents, can enable non-technical contributors, and it gives an example for each of your roles. Product managers can write requirements informed by the actual constraints of the codebase. Designers can turn Figma mockups into functional prototypes. Enabling non-technical contributors is one of four example uses in the guide, next to modernizing legacy codebases, accelerating onboarding, and automating incident response.